Must a developer send the largest allowed screenshots to get a sensible trade between results and spend? For computer use on Claude Opus 4.8, where the model operates a computer from screen images, the maximum is 2576px / 3.75MP, but internal testing points to a different setting when performance and cost both matter. The resolution it found to balance the two well is 1080p.